A production planner sees an identifier in a report and wants to paste it into the search box of the system it came from. If the report had cleaned up the identifier for matching, the search might find nothing.

The handoff contracts of Claude for Manufacturing, the plugin in anthropics/claude-plugins-official, are written to avoid that. A handoff contract defines the data one skill emits and another consumes. Any field holding one of the six join keys, the identifiers used to match records across systems, carries both the normalized key and the source system's verbatim value, never only one. The normalized form is what joins; the verbatim form is what a plant person recognizes and searches for. The join-key ladder is in `skills/data-consolidate/reference/join-keys.md`.